On the train home, a wedding planner remembers that Claude offered her a free way to restore her usage. She has only her phone with her and can't remember where the offer lives.

The offer is a limit reset, given occasionally to eligible plans, and Claude Mobile can redeem it, as can Claude on the web and Claude Desktop. The steps are the same in all three:

1. Go to Settings > Usage.
2. In the Limit resets section, click "Reset for free."
3. Confirm by clicking "Reset for free."

The confirmation step matters, because a reset can't be undone after it is used. What she gets back depends on the type shown: a five-hour reset, a weekly reset or a Fable limit reset.